Two engineers at a museum each need a second connector between Claude and an internal tool. One deploys the ticketing side through Argo CD, and the other runs the collections catalog with Docker Compose. Both have picked a fresh name but don't know where it goes.

Their existing Claude Enterprise MCP tunnel stack installs are named `mcp-tunnel`, and reusing that name can replace a running stack, so each new install takes a name like `mcp-tunnel-3`.

On Argo CD, the new name goes on the Application and on its namespace. On Docker Compose, it goes on the deployment directory, the one containing `docker-compose.yaml`, because Compose names a project after its directory. In both cases, the new name replaces `mcp-tunnel` in every step and command for the new install only, during setup and afterward.